**Recipe: per-model limits for a workspace, without a `model` filter**

*Problem.* You want the rate limits that one workspace applies to `claude-opus-5-6`. Claude Platform's Rate Limits API filters by `model` only on `/v1/organizations/rate_limits`. The workspace endpoint, `/v1/organizations/workspaces/{workspace_id}/rate_limits`, doesn't accept the parameter.

*Solution.* Fetch the workspace's entries and filter them in your own code. Add `include_inherited=True`, because the endpoint otherwise reports overrides only, and a group that the workspace never overrode would be missing. This example uses the Python SDK with an Admin API key in `ANTHROPIC_API_KEY`.

```python
import anthropic

client = anthropic.Anthropic()

rate_limits = client.organization.workspaces.rate_limits.list(
    "wrkspc_01JwQvzr7rXLA5AGx3HKfFUJ",
    include_inherited=True,
)

for entry in rate_limits:
    if entry.models and "claude-opus-5-6" in entry.models:
        for limit in entry.limits:
            print(f"{limit.type}: {limit.value} ({limit.source.type})")
```

*Why the test uses `models`.* A search of `display_name` for "5.6" would find nothing in the sample data, where `claude-opus-5-6` and `claude-opus-5-5` share an entry labeled "Claude Opus 5.5". The label "Claude Opus 4.x" likewise names none of its members exactly. That group spans `claude-opus-4-5`, `claude-opus-4-5-20251101`, `claude-opus-4-6`, `claude-opus-4-7` and `claude-opus-4-8`.

*Variation.* You can also look the model up on the organization endpoint first and then find its counterpart among the workspace entries. The sample responses line up on two keys. The workspace entry's `rate_limit_id` equals the organization entry's `id`, as with `rlt_016qriyigbdebqkzhMujdHkX`. The `group.id` is also identical on both sides, as with `rlg_01Kd5wMv8nSq2LcXy6tRfJ4b` for "Claude Opus 4.x".